**Q: Okay, confession: I hit "don't ask again" on Bash in Claude Code ages ago and sometimes just skip permissions entirely. I'm guessing plenty of people do the same?**

Plenty do. In its August 7, 2026 article on making auto mode the default, Anthropic reported that 62% of Claude Code users had used bypassPermissions or clicked "don't ask again" on Bash. It also reported that 25% of interactive sessions started in bypass permissions mode, which is one session in four. Anthropic cited these figures alongside its data on allow-rules and prompt approval rates as evidence that manual review can become habitual, part of its reasoning for switching to auto mode, in which a classifier checks each tool call.